Handing the summarizing step of a long conversation to a lower-cost model, while a larger model does the main work, is not possible with the Claude API's automatic, token-triggered summarization. Whichever model the request specifies also generates the summary, and no parameter overrides that choice. This same-model rule is a current limitation of threshold compaction, the beta feature enabled on the Messages API through the `compact_20260112` edit.